Consider a Claude message thread (beta, header `message-threads-2026-08-12`) whose create request puts one cache breakpoint in `system`, one in `tools` and one at the top level. Every continue request, which sends only new messages plus the top-level `cache_control`, already uses three breakpoints, because those from `system` and `tools` are counted again. A request with `thread` may carry 4 at most, which leaves room for one more. The Messages API rejects a fifth with a 400 `thread_unsupported_request`.